**`AsyncAnthropic()` with no credential in a session container**

`AsyncAnthropic()` is constructed with no arguments in the Python entrypoint of a Claude Managed Agents (beta) self-hosted sandbox that serves one session per container. No credential is passed to the client, because `EnvironmentWorker`, the SDK class that executes the agent's tools, uses the per-session work secret instead. Its `handle_item()` method is called without arguments too: it picks up the forwarded `ANTHROPIC_*` environment variables, `ANTHROPIC_WORK_SECRET` among them.

```python
import asyncio
from anthropic import AsyncAnthropic
from anthropic.lib.environments import EnvironmentWorker


async def main() -> None:
    async with AsyncAnthropic() as client:
        task = asyncio.create_task(EnvironmentWorker(client, workdir="/workspace").handle_item())
        await task


asyncio.run(main())
```

A complete entrypoint also turns SIGINT and SIGTERM into `task.cancel`.